A developer of an internal build-helper agent logs the reply after starting a cleanup of its notes and suspects failure, because the fields are mostly zeros and nulls. The cleanup is a dream, the Claude Managed Agents job (research preview, Claude API) that reorganizes a memory store from past sessions. Creation returns the full resource before the work is done:

```json
{
  "type": "dream",
  "id": "drm_01AbCDefGhIjKlMnOpQrStUv",
  "status": "pending",
  "inputs": [
    { "type": "memory_store", "memory_store_id": "memstore_01Hx..." },
    { "type": "sessions", "session_ids": ["sesn_01...", "sesn_02..."] }
  ],
  "outputs": [],
  "model": { "id": "claude-opus-5-6" },
  "instructions": "Focus on coding-style preferences; ignore one-off debugging notes.",
  "session_id": null,
  "created_at": "2026-04-29T17:04:10Z",
  "ended_at": null,
  "archived_at": null,
  "usage": {
    "input_tokens": 0,
    "output_tokens": 0,
    "cache_read_input_tokens": 0,
    "cache_creation_input_tokens": 0
  },
  "error": null
}
```

Nothing is wrong. A new dream has a `drm_` ID, `pending` status, empty `outputs`, four zeroed token counts, and null `session_id`, `ended_at`, `archived_at` and `error`. Here `model` comes back as an object holding `id`.